**Q: I've got my own planner logic and need to decide, turn by turn, what happens after each model reply. Is Claude Managed Agents the right tool?**

Probably not. What you describe is a custom agent loop, and the Messages API is built for that: it gives you direct prompting access to the model and fine-grained control over each step. Claude Managed Agents, which is in beta, serves a different need. It is a pre-built, configurable agent harness, meaning the loop, tool execution and runtime already exist and run on managed infrastructure. Choose it when the work is long-running or asynchronous and you would rather configure a harness than write one. Since your planner is the loop, stay with the Messages API.